**Allowing specific git commands instead of all of them**

A workflow can allow Claude Code particular shell commands by writing each one in full inside `Bash(...)`, in place of the broader `Bash(git:*)`. The pull request review example for the Claude Code Base Action, a GitHub Action that runs Claude Code, does this with two `git diff` commands against `HEAD~1`, one of them with `--name-only`. It adds `Read`, `Glob`, `Grep` and `Write`, and the whole comma-separated list is the value of `--allowedTools`.

```yaml
- name: Run Code Review with Claude
  id: code-review
  uses: anthropics/claude-code-base-action@beta
  with:
    prompt: "Review the PR changes. Focus on code quality, potential bugs, and performance issues. Suggest improvements where appropriate. Write your review as markdown text."
    claude_args: '--allowedTools "Bash(git diff --name-only HEAD~1),Bash(git diff HEAD~1),Read,Glob,Grep,Write"'
    anthropic_api_key: ${{ secrets.ANTHROPIC_API_KEY }}
```